**Briefing: governance in a large Claude Code rollout**

**The situation.** Governance questions come up early when a large organization adopts Claude Code, and this is especially so in regulated industries. Anthropic made this observation in "How Claude Code works in large codebases," an article published on May 14, 2026.

**The questions.** Anthropic offers three examples of what gets asked:

- Who controls which skills and plugins are available? Skills are packaged instructions for specific task types, and plugins bundle skills, hooks and MCP configurations so that a working setup can be distributed across an organization.
- How does the organization prevent thousands of engineers from independently rebuilding the same thing?
- How does it make sure that AI-generated code goes through the same review process as human-generated code?

**The suggested starting position.** To address these questions early on, Anthropic suggests beginning with three measures: a defined set of approved skills, required code review processes, and limited initial access. The organization then expands as confidence builds.

**The people involved.** Anthropic reported that the smoothest Claude Code deployments it had observed were at organizations that establish cross-functional working groups early. Such a group brings together representatives from engineering, information security and governance. Its members have two jobs: they define requirements together, and they build a rollout roadmap.

**The weight of each claim.** The three starting measures are Anthropic's suggestion for handling governance questions. The point about working groups is an observation that Anthropic drew from deployments it had seen by the time of the article.